**Q: I maintain a hand-written table of which Claude models can run with thinking off. There's no API for this, is there?**

There is: the Models API lets you check which Claude models can run without thinking, so your code can look the answer up instead of relying on a manual table. The way to perform that check is explained at `https://platform.claude.com/docs/en/build-with-claude/thinking.md`. That page answers two neighboring questions that you might otherwise add as columns to your table. One is which models write progress updates. The other is the set of thinking display options, including the beta headers that go with them and how they behave when streaming.